Product manager Noor uses Claude Code for small fixes to a marketing site. After Claude replies, faint gray text in the input box proposes exactly the step she wanted next, and she has been retyping it word for word.

That text is a prompt suggestion, which Claude Code can offer based on the conversation history. To use it, she presses `Tab` or `Right arrow`, which places the suggestion in the prompt input, and then presses `Enter` to submit. When a suggestion isn't useful, she starts typing and it is dismissed.

If she leaves many suggestions in a row unused, Claude Code shows them less often and displays `Showing fewer prompt suggestions · use one to bring them back`. Using a suggestion restores the usual frequency.